The "ZMail JS SDK" does not exist as a standalone library. The Zoom Mail Integration reference (`zmail-sdk.md`) marks this point as important. That file belongs to the zoom-apps-sdk skill of the partner-built Zoom plugin for Claude, kept in Anthropic's knowledge-work-plugins GitHub repository. It names two tools for Zoom Mail work instead: the Zoom Mail REST API, which handles server-side email operations, and the Zoom Apps SDK, which is used to build mail plugins that run inside the Zoom client.